An integration that assumes RS256 signatures, the OpenID Connect default, will meet ES256 ID tokens by default in the beta for signing in with Claude. One that expects to force a new sign-in will find that apps can't require it. Those are the two known departures from the standards, and using pushed authorization requests (RFC 9126) is left to the app's choice. Otherwise the discovery document conforms to OpenID Connect Discovery 1.0, and the ID token and sign-in flow conform to OpenID Connect Core 1.0.